"How CodeRabbit used Claude to build an agent orchestration system" is an article that Anthropic published on May 27, 2026. It belongs to the series "How startups build with Claude," which highlights how startups are transforming their industries with AI. The article describes a layer that CodeRabbit built on Claude and placed between a coding request and a coding agent. That layer produces a structured coding plan, which the team can review before any code is generated.